**When Zoom sample code and the Linux SDK disagree**

Code copied from a reference sample may call a method by a name that is out of date, a warning given among the compilation tips in the Zoom plugin's guide to the Meeting SDK for Linux. To avoid or resolve such a mismatch, compare each signature with what the SDK itself declares. The guide says this check should always be made against the actual SDK header files, which it calls authoritative.